**The Publish app button and its dialog box**

**Publish app** appears twice when an organization with invoiced billing publishes a Linked billing app in the Claude Console. You click it once to open a dialog box, then click the button of the same name inside that box. Invoiced billing means Anthropic invoices your organization for API usage. You need the Admin role, and client authentication has to be set up beforehand. Linked billing is part of the Claude Platform OAuth beta.